**Q: How do I make Claude answer the same way in every chat in a project?**

Use project instructions, which are standing directions for how Claude should behave and respond within a single project. Open the project, click "Set project instructions," write what you want, and click "Save instructions."

From then on, Claude uses those instructions for all the chats within that project, so you don't need to restate them each time. For a newsletter project you might write: "Reply in short paragraphs and suggest two headline options for each draft." Don't put this guidance in the project's name or description, because Claude does not have access to those details.